Suppose Claude needs to find text in a project, change a file and then execute a command. In Claude Managed Agents (beta), the finding and changing belong to the file operation tools, which can read, write, edit, glob and grep files. Executing the shell command is the job of the Bash tool. Both kinds of work happen inside the session's sandbox, and both tool categories come built in with the managed harness.